**Questions and Answers on Scaffolding in the `k12-lesson-differentiation` ELA Reference**

These answers describe the English language arts (ELA) rules in Anthropic's `k12-lesson-differentiation` skill, which adapts an existing lesson into tiered versions and is included with Claude for Teachers.

**What makes something a scaffold?**
The reference applies one test: does the support leave the intellectual work to the student, or does it perform the work for the student? A support that performs the work does not qualify as a scaffold.

**Which supports may below-level students receive?**
Rule R4 names sentence supports, graphic organizers, annotation cues and vocabulary supports. All must aid thinking without revealing answers, so hints that give away answers and simplified content substitutes are never allowed.

**Does the grade level determine the main scaffold?**
It does not. The primary scaffold follows the literacy task, and it is chosen before the scaffold density cap, which limits embedded scaffolds to 1–2 per task. For a lesson with several task types, the choice goes to the task where below-level students most need support.

**Can comprehension scaffolds help every struggling reader?**
The reference says they cannot make up for missing decoding or reading fluency, which it treats as hard prerequisites for comprehension work. Giving such scaffolds to a student whose root problem is foundational is what it calls the most common failure mode in K–5 below-level differentiation.

**Are comprehension scaffolds therefore off limits in K–2?**
They remain appropriate as concurrent supports, though not as root-cause interventions. The reference notes that phonics or decoding gaps are possible at these grades, especially for a student receiving Tier 2 support.